**Same company, same organization, so the workspace shouldn't matter, right?**

*We send first attempts to Claude from one workspace and run retries after refusals from a second one. I assumed that a fallback credit token is valid across the organization.*

The workspace does matter. In the fallback credit beta (`fallback-credit-2026-07-01`), the token that comes with a refusal has to be redeemed from the workspace where that refusal happened. A retry from your second workspace gets a 400 `invalid_request_error`:

```text
fallback_credit_token: does not belong to this workspace
```

Move the retry to the workspace that received the refusal. Amazon Bedrock and Claude Models on Google Cloud (Google managed) have no workspaces, and there the token is bound to your caller identity.